Two colleagues at a grant-writing nonprofit disagree about whether to chain AI agents one after another, each handing its result to the next, and want a checklist to settle it.

Anthropic's March 5, 2026 article "Common workflow patterns for AI agents—and when to use them" calls this a sequential workflow. It recommends the pattern for multi-stage processes where each step depends on the previous output, data transformation pipelines where each stage adds specific value, tasks that can't be parallelized due to inherent dependencies, and draft-review-polish cycles.

Anthropic advises skipping it when a single agent can handle the entire task effectively, or when agents need to collaborate rather than hand off work. Forcing a task into sequential steps that it doesn't naturally fit adds unnecessary complexity. A proposal that is drafted, reviewed and polished matches the list, unless one agent already does the job well.